To let Claude look up a product or supplier by ID through the Messages API, an application describes the lookup with three fields: what it is called, what it does, and which input it takes. Those fields are `name`, `description`, and `input_schema`, the last being a JSON Schema object:

```python
{"name": "get_record",
 "description": "Get a product or supplier record by ID.",
 "input_schema": {"type": "object",
                  "properties": {"id": {"type": "string"}},
                  "required": ["id"]}}
```

In the Claude Python SDK, a dictionary of this shape is typed as `ToolParam`.